**Backward compatibility in SEP-985**

SEP-985, "Align OAuth 2.0 Protected Resource Metadata with RFC 9728", is a Standards Track proposal for the Model Context Protocol (MCP). It was created on 2025-07-16 and has reached Final status. A Final SEP is kept as a historical record of the design as accepted, so later protocol changes do not appear in it. The current MCP specification and its changelog hold the authoritative requirements.

The proposal concerns protected resource metadata, the information an MCP server publishes that includes the URL of its authorization server. SEP-985 called itself fully backward-compatible, and the claim rests on two points about how a client finds that metadata.

The first point is that nothing was taken away. Before the proposal, the MCP spec required a server returning 401 Unauthorized to use the `WWW-Authenticate` HTTP header to indicate where its metadata lived. SEP-985 kept support for that header as a route to the metadata.

The second point is that the addition reused something familiar. SEP-985 introduced a fallback: when the header is absent, or is present without the `resource_metadata` parameter, the client requests `/.well-known/oauth-protected-resource`. That path was not invented for the proposal. MCP had already defined the `.well-known` metadata path as a MUST-support location, and what SEP-985 introduced was the mechanism of falling back to it.

Both discovery routes therefore used pieces that were in the spec already: a header that servers had been required to send, and a location that MCP had marked as mandatory to support.